**Q: A colleague told me that Claude's graphing skill in claude-tag-data-viz leaves the legend off a one-line chart on purpose. True?**

Yes, your colleague is correct about the default. The graphing skill in the claude-tag-data-viz plugin calls for a legend only when a chart has more than one series. With a single series, the title does the naming, because the skill expects the title to state what the chart shows. A chart with one line therefore goes without a legend box, while a chart that compares two or more lines is the case where a legend belongs. The skill lists this among its defaults of good charts, which Claude is told to deviate from when the data argues for it.